A team-scheduling app lets staff log in with their Claude accounts. Weeks after a login, the developer wants to confirm that a person's access still stands. His current idea is to force everyone through the login page again every few days.

Sign in with Claude, a beta feature of Claude Platform, has a mechanism for this called offline access. An app that asks for offline access at sign-in can get new ID tokens later, the signed tokens that carry the user's approved details. Checking that a user's access hasn't ended is one use for them.

A sign-in with offline access creates a sign-in connection. Either side can end that connection, the developer or the user, so the scheduling app should expect that it may have been ended.